**Q: My Zoom app is a Video SDK App, and the RTMS signing code asks for `clientId` and `clientSecret`. I'm guessing those are my SDK Key and SDK Secret?**

Yes, your guess is correct. In the Zoom RTMS handshake signature, those two variables depend on the app type. For a Video SDK App, `clientId` is the SDK Key and `clientSecret` is the SDK Secret. A General App uses its OAuth Client ID as `clientId` and its OAuth Client Secret as `clientSecret`. That mapping comes from the RTMS connection architecture guide in the Zoom plugin for Claude (`anthropics/knowledge-work-plugins`). For your Video SDK case, the SDK Key starts the message and the SDK Secret keys the HMAC:

```javascript
const message = `${clientId},${sessionId},${streamId}`;
const signature = crypto.createHmac('sha256', clientSecret)
  .update(message)
  .digest('hex');
```